**Q: Our writing assistant lets subscribers ask Claude whatever they like. After our company's EFS approval, those subscribers ride on it automatically, right?**

They don't. When people outside your company prompt the model and get open-ended responses, your Claude-based product is a "promptable offering." An application for Enterprise Frontier Safeguards (EFS, in beta) covers your company's internal use and leaves a promptable offering out.

Each customer of that product has to apply separately, either for EFS or for Legacy zero data retention (Legacy ZDR). There is one exception: Anthropic may let your company check eligibility itself, and in that case the customers don't need to apply. Your company can still submit an application for its own internal use while it sells the assistant.